### Leaked token on an MCP tunnel: which playbook?

*New on-call engineer here. Our wiki has one runbook titled "tunnel credential leak." Does Claude Enterprise treat every token leak the same way?*

No, split that runbook in two. Claude Enterprise has a leaked-token response and a compromise response for MCP tunnels. The leaked-token response is the fallback, used only when none of the compromise cases applies.

Two cases turn a token leak into a compromise:

- A connect token and a setup token could both have been exposed.
- You tried to revoke the leaked token and failed twice.

Possible exposure of both tokens is enough, so you don't need proof that someone used them. Other cases, such as an exposed private key or a suspected intruder, also call for the compromise response, which shuts the tunnel down and replaces it.